**Q: Do the tests in claude-tag-wif-gateway-sample need real Claude Tag tokens or network access, and what do they cover?**

They need neither. The suite in `tests/` runs fully offline with no Anthropic dependency, minting tokens with locally generated throwaway keys:

```bash
.venv/bin/python -m pytest
```

The tests confirm that the gateway rejects tokens with a wrong audience, a bad signature, an expired lifetime, a wrong issuer, `alg=none`, an unknown key id or missing claims, and that it accepts a valid token against a local JWKS (a JSON Web Key Set). `tests/test_issuers.py` covers the accepted issuer list: the default, one explicit issuer, two issuers verified with their own keys, a token naming an unlisted issuer, and a token signed with another issuer's key.